Habit leads a backend developer at a ferry operator to wrap every request body in an object named after the resource. For a timetable assistant on Claude Managed Agents, he drafts this body for `POST /v1/agents`:

```json
{
  "agent": {
    "name": "Timetable helper",
    "model": "claude-opus-5-6"
  }
}
```

That shape is wrong. The API for the agent, the stored configuration that sessions refer to, is flat: `model`, `system`, `tools` and the other fields are top-level fields and are not wrapped in an `agent:{}` sub-object. The corrected body lifts everything up one level:

```json
{
  "name": "Timetable helper",
  "model": "claude-opus-5-6",
  "system": "Answer questions about ferry departures."
}
```

The word `agent` belongs elsewhere. When he later creates a session, that call takes an `agent` argument that references the agent he already created by its ID.